Diego changed a default value in a hand-written part of anthropic-sdk-typescript. The automated compatibility check came back green, and he is ready to conclude that no user will be affected.

The repository's CLAUDE.md warns against that reading. Where CI runs the `detect-breaking-changes` job, it misses most breaks in hand-written API, and it misses all changed defaults and all newly rejected inputs. Contributors have to call those out themselves, so Diego describes his changed default in the PR description regardless of the passing result.

CLAUDE.md also covers a confusing failure. Suppose a PR targets a branch other than the one for the next release, and `detect-breaking-changes` fails. If the job fails the same way on that branch, the break comes from that branch. Comparing the two results tells a contributor where the failure originated.